# Worked Example: Who Does What When a Company Adopts the Claude Team Plan

A design studio creates a Claude for Work account on the Team plan and adds twelve employees. The events below show how the studio's role and Anthropic's role differ. An account on the Enterprise plan, the other Claude for Work plan, follows the same pattern.

**The account is created.** Under Anthropic's Commercial Terms of Service, the studio becomes the "Controller" of the data that its Users submit. Its Users are the employees on the team, and being Controller means that the studio holds control over their submitted data.

**A new designer is hired.** Whether the designer joins the team is the studio's decision, since a Claude for Work customer controls who can be a member.

**The designer asks Claude to draft a project brief.** Anthropic handles the request as the "Processor," the party that works with the data on the customer's behalf. Its processing is limited to what the studio has instructed and serves the purpose of providing the Claude service.

**A question arises about how submitted data can be used.** Instructions flow in one direction here: the studio provides them, and Anthropic follows them.

**The studio wants a copy of the project discussions.** As Controller, it may access data submitted by its Users, such as conversation history, and may export it.

| Action | Responsible party |
|---|---|
| Controlling team membership | Studio (Controller) |
| Giving instructions for data use | Studio (Controller) |
| Accessing and exporting Users' data | Studio (Controller) |
| Processing data as instructed to provide Claude | Anthropic (Processor) |